An administrator who does not want Claude Desktop on 3P holding a device awake can make sure that Claude never prevents sleep. The same change removes Claude's keep-awake switches from view, so users no longer see them in the app. Both results come from turning off the boolean managed-configuration key `keepAwakeEnabled`, labeled "Allow keep awake" and supported since version 2.7032.0.